What happens when a replayed `thinking` block no longer matches the conversation before it? On the Claude API's preserved-thinking models, including Claude Mythos 5.1 and Sonnet 5.5+, the reasoning after the edit point is lost (`drop_block`) or the request fails (`error`). Defaults differ by model and by surface, and Anthropic lists the outcome for each model. The mechanism is called the prefix check, and the two names attached to it are `input_transformations` and `prefix_mismatch_behavior`.